The `broker` value of `inferenceIdpAuthFlow` (since version 2.7032.0) makes Claude Desktop on third-party (3P) sign users in through the operating system's Microsoft Entra broker: Web Account Manager on Windows, or Company Portal on macOS. It does not work on Linux. This flow can satisfy Conditional Access device and token-protection policies. It requires Microsoft Entra ID, with `issuer` in `inferenceIdpOidc` set to `https://login.microsoftonline.com/{tenant-id}/v2.0`, and the required redirect URIs must be added to the Entra ID application registration.